**What must my MCP server offer for Claude Code to treat a call as an MCP task? And once it qualifies, does every call become one?**

For sessions outside the cloud, the server has to support tasks, it has to be an HTTP server, a stdio server or a claude.ai connector, and it has to be connected on MCP protocol revision 2026-07-28. Those are only the server-side requirements; further conditions cover the kind of session, where the call comes from, and your Claude Code version (v2.1.304 at minimum). Meeting all of them makes a task possible but doesn't guarantee one. On every call, the server makes its own decision about whether to start an MCP task, meaning a long job it runs itself.